On macOS or Linux, a checkout created with `--separate-git-dir`, or one where the current branch is a symbolic ref, gets turned away when Claude Code tries to upload it for review. Other symbolic refs are omitted, partial clones go up as working-tree snapshots on git 2.31 or later, and git 2.31 is the minimum for uploading a local repository. These rules arrived on September 29, 2026, in version 2.1.285, for the `/ultrareview` command.